A platform's mark, which identifies an end customer as eligible for Enterprise Frontier Safeguards (EFS), is accepted by Anthropic in place of Anthropic's own verification. On Claude Platform, this means the platform neither creates nor sends an EFS verification link for a customer it marked. The Claude Console might display a link to the Verification Portal (portal.anthropic.com) when a user profile is added or marked, and for a marked customer the platform doesn't need that link.